**Q: My Messages key works fine elsewhere. Can I reuse it for the Compliance API?**

*It starts with `sk-ant-api03-`.*

**A:** No. That prefix marks a Developer API key, which the Compliance API does not accept. The two key types it takes are a Compliance Access Key (`sk-ant-api01-...`) and a Console Admin API key (`sk-ant-admin01-...`). A request with any other key, or with no key, gets HTTP 404 with type `not_found_error` and the bare message `Not found`.

Two endpoints respond differently and return 401 `authentication_error` for such requests:

- `GET /v1/compliance/organizations/{organization_id}/settings`
- `GET /v1/compliance/organizations/{organization_id}/security_posture`

If you test your Developer API key against one of those two and then against the Activity Feed, you will see two different status codes for one cause.